**Q: Can I accept or reject a request for a higher spend limit from code? And do both actions give back the same object?**

You can do both, but the return types differ. The Anthropic TypeScript SDK provides beta `approve` and `deny` methods for spend limit increase requests, each taking the request ID followed by a params object.

```ts
const approved = await client.beta.organization.spendLimits.increaseRequests.approve(spendLimitIncreaseRequestID, { ...params });
const denied = await client.beta.organization.spendLimits.increaseRequests.deny(spendLimitIncreaseRequestID, { ...params });
```

Approval sends POST /v1/organizations/spend_limit_increase_requests/{spend_limit_increase_request_id}/approve and yields an `IncreaseRequestApproveResponse`. Denial sends POST /v1/organizations/spend_limit_increase_requests/{spend_limit_increase_request_id}/deny and yields a `BetaSpendLimitIncreaseRequest`.